Stargazers using an astronomy app ask what is overhead tonight, and the Claude API reply takes too long. The app's co-founder wants to know what the developer intends to test before any money moves.

Agreeing the plan is the first stage of a measured latency search, the Claude API method for comparing many speed changes, called levers, on an eval. The plan covers the levers in, the levers out and why, the budget for measuring, and the cost limit per task. It fits in about a screenful and states what will run, in what order, how long it takes, the price as a range, and what the co-founder will have at the end. One shortcut exists: had she named a budget and said not to wait, the plan would count as agreed, and the developer would write it at the top of the report and start.